**Add the marketplace first, then install the plugin**

Order matters when you install a plugin that a project's settings enable in Claude Code. If your machine doesn't have the marketplace that lists the plugin, adding that marketplace comes before the install. To add it, you need to know where it comes from. The project's maintainer can tell you, or you can open the project's `.claude/settings.json` and read the marketplace's source from the `extraKnownMarketplaces` setting.